Before launch, the engineer behind a museum's audio-guide script generator inspects a sample identity token. It names the workload and the audience, and it follows the SPIFFE token spec, but nothing in it says who issued it.

Spec compliance alone isn't enough for Workload Identity Federation (WIF) with the Claude API. Anthropic requires two claims on a JWT-SVID (a SPIFFE identity in a signed JSON Web Token) that the JWT-SVID spec doesn't mandate: `iss` and `iat`. Whatever SPIFFE implementation the museum runs has to be configured to populate both.

In SPIRE, the reference implementation, `iat` is set automatically, while `iss` comes from the `jwt_issuer` setting of SPIRE Server:

```text
server {
    trust_domain = "prod.example.com"
    jwt_issuer   = "https://oidc-discovery.prod.example.com"
    # ...
}
```

The snippet shows only settings relevant to federation, not a full SPIRE configuration.